**Two ways to check code changes for vulnerabilities**

Claude Code offers a choice of security checks depending on which changes matter and when. To have Claude look over the code changes it made itself and fix vulnerabilities while the session is under way, use the Security guidance plugin. To request a security pass at a moment of your choosing, covering what has changed on the branch you are on, run this command:

```
/security-review
```